**Q: I'm curious what pushed a telemedicine company like Medgate to try an AI coding tool in the first place. What was going wrong for their engineers?**

Before its Claude Code pilot, Medgate's engineering team was under mounting pressure to develop faster while keeping the reliability that healthcare demands. The feature backlog kept growing, and regulatory requirements kept evolving. Stefan Vogel, Head of Product Development, described it this way in Anthropic's case study: "Our development cycles were becoming bottlenecks to healthcare innovation. We needed to deliver faster while ensuring our existing systems remained bulletproof." The stakes came from Medgate's role connecting millions of patients in Switzerland and Germany with doctors, on infrastructure that has to work every time.